Priya leads a three-person team building a tool that drafts replies to supplier emails, and she cannot decide which Claude model to try first. Anthropic's article "Claude models explained: choosing the best model for your use case," written by Michael Segner and dated July 24, 2026, gave a default recommendation: start with the most intelligent generally available model and use effort level, a setting that affects quality, speed and cost, to dial in performance and cost. As use cases arise that are more sensitive to latency or cost, she can test lower-tier models until she finds the ideal fit. The article noted that some organizations go the other way, starting with the most cost-effective model and moving up classes until the quality bar is met. Anthropic's documentation on model selection includes both approaches.